**Our whole company leaves through one NAT address. When we roll out the Claude apps gateway, will its rate limits throttle sign-ins or people's Claude Code requests?**

Sign-ins can be throttled, but inference isn't affected. The `rate_limits` block in `gateway.yaml` applies only to the device-grant sign-in flow, never to `/v1/messages` inference traffic.

The limit to watch is `rate_limits.device_authorization`, which protects the unauthenticated device-authorization endpoint. It defaults to `max` 30 per `window_seconds` 600 and is counted per IP address, so everyone behind your shared egress IP draws on the same allowance. Raise it for a large organization in that position. The value below is only an illustration:

```yaml
rate_limits:
  device_authorization:
    max: 300
    window_seconds: 600
```